Seeing what a connector is doing, and working with it inline in a Claude conversation instead of moving to another tab, is possible when a Model Context Protocol (MCP) server draws its own interactive interface inside the chat. Anthropic shipped support for this in Claude in 2026. The extension that gives servers this ability is called MCP Apps.